**To reject a spend limit increase request in the Claude API, do I send a DELETE on the request's ID?**

No, rejecting is a `POST` to a dedicated path. The Deny Spend Limit Increase Request endpoint, in the Claude API's beta organization endpoints, denies a pending spend limit increase request:

```
POST /v1/organizations/spend_limit_increase_requests/{spend_limit_increase_request_id}/deny
```

Put the request's ID in place of `{spend_limit_increase_request_id}`. The call mirrors the approve endpoint, which uses the same path ending in `/approve`, and both are for requests that are pending. A deny call to this API counts as a `decision` resolution, and `"denied"` is one of the three status values a request can have.